**Where do MCP clients and servers say which extensions they support?**

*I'm new to the Model Context Protocol. If my server has some optional add-on, how does the other side ever find out about it?*

Through capabilities. Those optional add-ons are called extensions, and SEP-2133 (the MCP extensions proposal, created 2025-01-21) has each side declare them in its own capabilities structure: a client uses `ClientCapabilities`, and a server uses `ServerCapabilities`. The client's declaration travels in the `initialize` request and the server's in the `initialize` response. The proposal names a third place as well, the Server Card, but that was still in progress when SEP-2133 was written. The SEP preserves the design as accepted, so later protocol changes appear only in the current MCP specification.